Hitting a subscription plan's usage limit in Claude Code doesn't have to stop your work, because usage credits let you keep going beyond it. Managing them takes a claude.ai subscription sign-in done through `/login`; an API key won't do. If your organization can't turn usage credits on, you may not find the command at all. Where those conditions are met, the command to run is `/usage-credits`.